Not all data gets produced or deleted in answer to a privacy request. Grounds for holding something back can include privilege, security, trade secrets, third-party privacy, freedom of expression, transactional necessity, a legal obligation to retain, the establishment or defense of legal claims, and backup rotation accommodations. Their scope differs across jurisdictions and regimes, so each must be researched, checked for currency, flagged if uncertain and pinpoint-cited to the controlling statute, regulation or case. Those are the instructions Claude receives in Step 4, exemption analysis, of `dsar-response`, the Data Subject Access Request skill in Anthropic's claude-for-legal repository.